**`properties` on Notion data sources and pages**

The `properties` field in the Notion API maps property names to objects, with different contents depending on what owns it. A data source, which owns a schema and rows within a database, stores configuration there. A page stores values:

```
data source:  name → {id, type, <type>: {config}}
page:         name → {id, type, <type>: <value>}
```

Query filters are keyed by property name and type. This description comes from the notion-api skill in Anthropic's claude-tag-plugins repository.